The domains anthropic.com and claude.com are the ones that Anthropic uses for marketing email. Every marketing email from Anthropic is sent from an address that ends in one of these two domains. A recipient can use this pattern to help identify legitimate marketing communications from the company by reading the end of the sender's address and checking whether it is anthropic.com or claude.com.